# Comparison: How the Backend and Frontend of the Hello World Zoom App Connect to Zoom

In the Hello World Zoom App from the partner-built Zoom plugin for Claude, the server and the web page each connect to Zoom in their own way. The server sends the user into the Zoom client, and the page finds out whether it is running there.

| | Backend (`server.js`) | Frontend (`public/index.html`) |
|---|---|---|
| Job | Opens the app in the Zoom client | Initializes the Zoom Apps SDK |
| Timing | After the OAuth code is exchanged for tokens | After `DOMContentLoaded` |
| Call | POST to `https://api.zoom.us/v2/zoomapp/deeplink` | `sdk.config()` |
| Input | Body `{ action: '' }`, with the access token as a Bearer header | Version `'0.16'` and four capabilities |
| Field read from the reply | `deeplink` | `runningContext` |
| Next step | Redirect the user to the deeplink | Show where the app is running |

The four capabilities that the page passes are `shareApp`, `getMeetingContext`, `getUserContext` and `openUrl`.

When the page is opened outside Zoom, it points back to the server. An error caught during SDK initialization replaces the content with "Not running inside Zoom client" and a link to `/install`, the route that begins authorization. A second safeguard is a 3-second timer, which acts only if the content still reads "Loading...":

```javascript
setTimeout(() => {
  if (document.getElementById('content').textContent === 'Loading...') {
    document.getElementById('content').innerHTML =
      '<div class="error">SDK timed out. <a href="/install">Install App</a></div>';
  }
}, 3000);
```